Which stages does a dynamic workflow intend to go through? In Claude Managed Agents (beta), the client can't see the workflow itself, yet it learns the declared stages as soon as the run is created. Every declared phase comes with an `id` to match against later phase events, plus a `name` and a `description`. A workflow may declare no phases at all, and a declared one may never start. This outline is the `phases` field of the `workflow_run.created` event.